The status bar of a shipment-tracking assistant assumes that a note precedes every carrier lookup. In testing it sometimes hangs waiting for one, and at other times a brief comment from Claude never reaches the screen.

The bar is fed by progress updates, the short notes Claude writes between tool calls, returned as thinking blocks when `thinking.display` is `"updates"` (a Messages API beta, `thinking-display-updates-2026-08-18`). Supported models such as `claude-opus-5-5` can skip an update or write a short remark as a text block instead, so the app must handle both cases. This Python loop over the SDK response does so:

```python
for block in response.content:
    match block.type:
        case "thinking" if block.thinking:
            print(f"Update: {block.thinking}")
        case "tool_use":
            print(f"Tool call: {block.name}")
        case "text":
            print(block.text)
```

A tool call prints with or without a preceding note, and text remarks are displayed too.